The context window is 1M tokens on Claude Fable 5.2, Claude Opus 5.6, Claude Sonnet 5.6 and Claude Haiku 5.5. How much text that holds depends on the tokenizer. The current one, which arrived with Claude Opus 4.7, maps 1M tokens to roughly 555k words or 2.5M Unicode characters. Models from before it fit about 750k words into 1M tokens, and 200k tokens is roughly 150k words.